# Worked example: reviewing one branch of a stack with `/code-review` in Claude Code

A developer uses Graphite to keep three dependent branches stacked on top of each other, and she is working on the middle one. She runs Claude Code's review command with no target:

```
/code-review
```

Claude Code 2.1.347 (December 14, 2026) changed what this reviews. With no target, in a Graphite or git-town stack, the command became limited to the current branch. To have the whole stack reviewed, she names the range herself:

```
/code-review origin/main...HEAD plus uncommitted changes
```

Suppose the review returns three findings. One carries a label about security, one carries a label tied to her repository's `REVIEW.md` file, and one has no label. She looks for the word "Important" and doesn't find it. Version 2.1.347 removed that label and began labeling findings about security or about your `REVIEW.md`. The unlabeled finding still needs her attention, because any finding with no label is important.

She then wants to edit `REVIEW.md` but can't tell whether her edit will make reviews better. The same release added a command for that question:

```
/eval-builder
```

`/eval-builder` tests `/code-review` on your past pull requests so that you can see whether a `REVIEW.md` change helps. It arrived as a beta on paid Claude plans, so she needs to be on one of those plans to use it.